Lena, a freelance web developer, leaves her laptop at a coworking desk and follows a Claude Code task from her phone over lunch. The building's Wi-Fi drops for a few minutes, and on another day the laptop falls asleep. She assumes each interruption means walking back to set up the phone link again.

She is using Claude Code Remote Control, which connects the Claude mobile app or claude.ai/code to a session on her own machine, and it is built to survive these interruptions. If the laptop sleeps or the network drops, Claude Code reconnects automatically when the machine comes back online.

There are exceptions: Remote Control has certain documented limitation cases in which this automatic reconnection doesn't apply. The session also still lives on the laptop, so the computer has to be on and the `claude` process running for her phone to work with it.